Straightforward questions about properties, markets and portfolios are what one real estate plugin in the Claude marketplace invites its users to ask. Its description opens with the words "Ask straightforward questions about properties, markets and portfolios to get the answers you need from Yardi Matrix." The plugin making that offer on claude.com is itself called Yardi Matrix.